One question with 5 subparts counts as 5 questions, which exceeds the 2-3 answerable prompts allowed per turn when the commercial-legal plugin in anthropics/claude-for-legal interviews a new user. The practical check is the screen: a user should be able to answer without scrolling, and a batch that spills past one screen is too large. Structured tap-through questions are favored wherever they can be used, since they call for no typing or scrolling. These batch-size rules are among the instructions to Claude in the plugin's cold-start-interview skill.